**Q: We use different systems from the defaults. How do I hook Claude for Legal up to ours, and what happens when a skill expects a system we haven't connected?**

Swap the connectors, which are the links that give Claude access to your data. Point the plugin's `.mcp.json` file at your team's own CLM (contract lifecycle management system), DMS (document management system), e-discovery platform, launch tracker or HRIS (human resources information system).

On the second question, the README of Anthropic's claude-for-legal repository says that skills fall back gracefully when a connector isn't configured, with "no silent no-ops." In other words, a skill is not meant to quietly do nothing because a connector is missing.